Which credential is in play when an agent turns a bug fix into a PR? In Claude Managed Agents (beta) the answer changes from step to step. The work begins with edits to files in the mounted repository. Sending the branch to GitHub is a `bash` command, authenticated by the git proxy with the `authorization_token` set on the `github_repository` resource. Creating the pull request relies on a different secret, the GitHub MCP OAuth credential kept in a vault, because that step runs through the MCP tool `create_pull_request`.